# Reviewing the allowed cases in terraform-provider-anthropic

REVIEW.md in `anthropics/terraform-provider-anthropic` normally has reviewers report every breaking change as a blocking finding. It makes two exceptions. The first is an error moved from apply to plan, allowed when every plan it rejects is one whose apply already fails on the base branch. The second is a break that comes with a state migration, such as a schema `Version` bump with a `StateUpgrader` for a changed attribute, or `MoveState` for a renamed resource type.

When a pull request falls under one of these and shows its conditions, the reviewer files no finding against the change itself. A note that does not block takes its place and records three things: the case that applies, the pull request's evidence for each condition, and the findings from CI's `breaking-changes` job that the case accounts for.

The exception depends on every condition. Consider a migration that supplies an upgrader from the latest `Version` only, although one is required from every earlier `Version`. That condition is not met, so the reviewer writes the usual blocking finding and names it. The outcome is identical when a condition might hold but the pull request fails to show it.

Adding a state upgrader is also one of the compatible alternatives that a blocking finding offers when one exists. The others are to deprecate first, to accept both spellings for a release, to narrow the condition, and to keep the old default.